**Q: I saw something called Brandfetch in the Claude marketplace. What is it for?**

Brandfetch is a plugin listed in the Claude marketplace at claude.com/marketplace/plugins/brandfetch. Its tagline is "Make everything Claude creates on-brand," and the longer description gives its purpose as making everything Claude creates look and sound on-brand. The phrase covers two sides of a brand: appearance ("look") and language ("sound"). To that end, the listing says, the plugin brings a company's logos, colors, fonts, and voice into the conversation with Claude. The marketplace page carries an "Add to Claude" link, which opens in a new tab.